**How Safety Cases and readable copies are encrypted in an EFS bucket**

Safety Cases and readable text copies of flagged prompts and responses rely on the Cloud Storage bucket's own encryption when a platform offers Claude on Google Cloud with Enterprise Frontier Safeguards (EFS, beta). This stays true for a platform that created and registered a key of its own. That optional key, a customer-managed encryption key (CMEK), lets the platform cut off access to the encrypted records, and its protection doesn't extend to those readable files.